**Question from a developer scripting agent setup:** I build `allowed_domains` for a Claude Managed Agents `web_search` tool from a spreadsheet of about 80 vendor sites, with some repeats. Some weeks the sheet is blank. Will the API accept whatever comes out?

**Answer:** No, all three cases are rejected. Each `allowed_domains` or `blocked_domains` list on a `web_search` or `web_fetch` entry in the `configs` of `agent_toolset_20260401` takes 1-64 domains of 1-255 characters each. Remove the duplicates and cut the list to 64 or fewer. An empty list is invalid too. If a blank sheet should mean "no restriction", leave the field out or send `null`:

```json
{
  "type": "agent_toolset_20260401",
  "configs": [
    { "type": "web_search", "name": "web_search", "enabled": true, "allowed_domains": null }
  ]
}
```